A cookbook publisher's script asks Claude for an entire manuscript in one non-streaming call and stops with a `ValueError`. A colleague finds that giving the client a short time limit makes the error vanish, and calls it fixed.

It isn't fixed. The Anthropic Python SDK raises a `ValueError` when it expects a non-streaming request to run longer than approximately 10 minutes. Two things disable that error: passing `stream=True`, or overriding the `timeout` option on the client or on the request. That explains why the colleague's change silenced it.

The underlying problem remains, though. When a non-streaming request's expected latency is longer than its timeout, the client ends the connection and retries without having received a response. For the manuscript, `stream=True` disables the error and also matches the advice to consider the streaming Messages API for longer-running requests.